Nobody at an event-seating company wants to experiment on the server that wedding planners connect to every day, yet the new flow that registers people as they add the connector in Claude has to be tried somewhere.

Sign-up from a connector (signing in with Claude, beta) makes a test server a prerequisite. It is a copy of the connector and of its authorization server, and the connector's listing must not use it.

A person is required as well. Testing and review need a Console Admin who manages the listing on claude.ai with the same Claude account. At this company the CTO is the Claude Console Admin, while a marketing colleague manages the listing under her own account. The company arranges for one Claude account to cover both jobs before testing starts.